**Q: Model-written security patches are hit or miss for us. Has anyone found something that makes them consistent?**

One pentester did, according to Anthropic's guide "Using LLMs to secure source code" (May 27, 2026), which covers working with Claude Opus. That pentester's generated patches were inconsistent, some good and some bad, until the harness (the tooling that drives the model) told the model to validate each patch by re-running the proof of concept against the patched code. A proof of concept is a working demonstration that triggers the vulnerability. Re-running it gave the model feedback to iterate against. The guide reports that patch quality jumped as a result and that human review took less time.